A customer that wants nothing beyond zero data retention (ZDR) on Covered Models may be surprised by the name of the form it has to complete. When a Claude Platform vendor's customer applies to Anthropic directly for ZDR, it opens **Programs** in the Verification Portal. The form to fill in there, including for a ZDR-only request, is the Enterprise Frontier Safeguards application.